**Q: Which agent pattern suits something like a document approval chain, where the steps need to be the same every time?**

A: A sequential workflow fits that case. Anthropic's "Building Effective AI Agents" guide describes sequential workflows as using predetermined control flow with defined execution paths, so transitions from one agent to the next are predictable. It names document approval chains and compliance checks as examples of the repeatable processes for which this is ideal. Sequential workflows also provide clear audit trails and deterministic behavior, which the guide says makes them well suited to regulatory environments where process consistency and traceability are critical.